**How would Adspirer Marketing Analytics & Attribution help me tell whether a channel is getting more credit than it deserves?**

Two of its features bear on this. Adspirer Marketing Analytics & Attribution, a read-only plugin in the Claude marketplace, supplies multi-touch attribution context across your paid channels, meaning a view of credit that considers more than one ad interaction on the way to a conversion. It also offers competitor ad research, placed beside your own creatives. The listing groups these with conversion-funnel diagnosis under attribution and funnel analysis, and its claim is that they let you see where budget is being over-credited and where it is being under-credited.